**Our internal MCP server timed out last night while an agent session was running. Which error type should my alerting look for in cases like that?**

Look for `mcp_connection_failed_error` on a `session.error` event. Claude Managed Agents (beta) uses this type when a Model Context Protocol (MCP) server couldn't be reached, which covers network errors, timeouts and HTTP failures that aren't about authentication. The same type has one more cause: an organization admin turning off the MCP connector in the Claude Console. So the alert doesn't always mean your server is down. The event's `mcp_server_name` tells you which server it concerns. Credential problems get a separate type, `mcp_authentication_failed_error`.